An IT administrator supports two engineering teams, each with its own AWS account, and the payments team wants its Claude usage to land in its account without the search team borrowing it. He has been thinking of handing each team a different gateway URL.

A single Claude apps gateway can split them. Giving an upstream in `gateway.yaml` a `groups` list means only developers in those identity provider (IdP) groups reach it, on the first try and on failover:

```yaml
upstreams:
  - name: bedrock-payments
    provider: bedrock
    region: us-east-1
    auth: {}
    assume_role:
      role_arn: arn:aws:iam::111111111111:role/claude-gateway-bedrock
    groups: [payments-eng]
```

He adds a matching entry for `search-eng`. An upstream with no `groups` list is open to every developer, so a shared one goes last. All providers accept `groups`, which requires Claude Code v2.1.314 or later on every gateway replica.